`/authorize` is the browser-facing OAuth endpoint, and it is the one endpoint that doesn't move when OAuth is split for an MCP tunnel on Claude Platform (research preview). The user's browser requests it on your existing public hostname, which your source-IP allowlist setup already includes. Everything that Anthropic's back end needs from the authorization server travels through the tunnel: `/token`, `/register` and the discovery documents.